The Salesforce Development plugin, which is used to build apps and agents on the Salesforce Platform, appears in the Claude marketplace with its developer tier shown as Verified. The marketplace explains that label this way: "Verified plugins come from developers whose identity Anthropic has verified." The tier is therefore a statement about the identity of the developer behind Salesforce Development.